**To downgrade self-hosted Claude Managed Agents, I just run the database migration in reverse, right?**

No, an upgrade's migration can't be reversed. Your method depends on whether the old release, the one you ran before upgrading, is able to run on the migrated database:

- **Redeploy the old release** when it accepts the migrated database. Every record stays.
- **Restore your backup** when the old release refuses the migrated database. Everything written since the backup started is lost.

Note where the restore's cutoff falls: it is the moment the backup began. Those are the two rollback methods for a self-hosted Claude Managed Agents deployment.